**Q: email-agent demo (anthropics/claude-agent-sdk-demos): how does the browser find out that UI state changed?**

Over a WebSocket. In the demo's UI State and Components System, the frontend is a React app with two relevant parts, a Component Renderer and a Component Registry. The frontend connects by WebSocket to a backend class called `WebSocketHandler`, whose job is to broadcast state updates and components. A state change reaches the client as a message of this shape:

```typescript
{
  type: 'ui_state_update',
  stateId: string,
  data: any
}
```

A component that should be rendered arrives separately, in a message whose `type` is `'component_instance'`.